A ferry operator's Ruby back office defines an incident form as the class `IncidentReport` and a timetable lookup as the class `TimetableLookup`. Wanting Claude to process a season of crew logs in one bulk submission, the developer dropped both classes straight into the request settings.

That is the one place they don't fit. In the Claude Ruby SDK, the `params` of a Message Batch request, submitted through `client.messages.batches.create`, don't take a `BaseTool` class (here `TimetableLookup`) or a `BaseModel` class (here `IncidentReport`). The definitions have to be passed as hashes.

The classes stay useful, because `.to_json_schema` gives a class's schema:

```ruby
report_schema = IncidentReport.to_json_schema
lookup_schema = TimetableLookup.to_json_schema
```

The developer builds the hashes for `params` from those schemas, so the form's fields remain defined in the class and nobody retypes them by hand.